8am MyCase is a plugin listed in the Claude marketplace on claude.com. It connects MyCase, the legal practice management software made by 8am, to Claude. According to its listing, the plugin lets users look up and update matters, contacts, tasks, time and billing without leaving their AI workspace. Looking records up works through plain-language requests, while having Claude add or update records is a feature of the Advanced MyCase plan.